Fetching information from the GitHub API is not the agent's job in the communication flow diagram of the Observability Agent, the Claude Agent SDK recipe in Anthropic's claude-cookbooks repository. The "Fetch info" message to the API comes from a middle participant, and the API's "Return data" reply goes to that same participant before any results reach the agent. The component in that position, between agent and API, is the GitHub MCP server.